Pavel inherited an old image-parsing library written in C. He suspects it mishandles memory somewhere, and he needs findings that a colleague can review and act on.

Recipe 06 of the Claude Agent SDK cookbook, "The Vulnerability Detection Agent" in the anthropics/claude-cookbooks repository, builds a vulnerability-discovery agent for this kind of job. The agent threat-models a C target, hunts memory-safety bugs, and triages what it finds into a report a reviewer can act on.

For the hunt, the recipe uses an agentic find loop built on the built-in `Read`, `Grep` and `Glob` tools instead of hand-rolled file access, so Pavel has no file-reading helpers of his own to write for that loop. The notebook is `06_The_vulnerability_detection_agent.ipynb` in the `claude_agent_sdk` folder, with companion code in `vulnerability_detection_agent/`.